**Surely the smartest Claude model is always the right pick if I can get it?**

Capability is only one of three things to weigh. A model decision compares capability, speed and cost across the Claude model family, and the most capable model can be too expensive at scale, just as the cheapest can fall short on quality. The guide "Choosing the right model" (platform.claude.com/docs/en/about-claude/models/choosing-a-model) covers this evaluation.

Among the newest models Anthropic measured, the order from lowest to highest cost and capability is Claude Haiku 5.5, Claude Sonnet 5.5, Claude Opus 5.5 and Claude Fable 5.2, the frontier model. For high-volume work with outputs you can check, try Claude Haiku 5.5 first. Compare candidates on cost per completed task.